**Choosing a model when mid-session system context is a requirement**

*Our design depends on appending system instructions during a Claude Managed Agents session. I'm deciding between Claude Sonnet 5, Claude Haiku 5.5 and an Opus model. Any of those a problem?*

Claude Sonnet 5 is, because the `system.message` event is model-gated and Claude Sonnet 5 does not support it. Claude Haiku 5.5 does, and an Opus model does if it is Claude Opus 4.8 or later. The supported set is:

- Claude Fable 5.2, Claude Fable 5.1 and Claude Fable 5
- Claude Mythos 5.2, Claude Mythos 5.1 and Claude Mythos 5
- Claude Opus 4.8 and later
- Claude Sonnet 5.5 and later
- Claude Haiku 5.5

The check covers only the agent's primary model.